**Can my API and token endpoint share a host?**

*Our API lives on the same hostname as our token endpoint. I assumed that host is off limits in Allowed API hosts. True?*

Not always. In a Claude Tag authorization server connection (part of federated agent access), **Allowed API hosts** can include the token endpoint's host when two conditions are both met. First, the token endpoint's address needs a folder of its own, like `/oauth2` in `https://auth.example.com/oauth2/token`. Second, you have to list **Allowed API paths**, and those paths can't overlap the endpoint's folder. If your token endpoint has no folder of its own, or you list no paths, its host can't go in **Allowed API hosts**.